Elasticsearch has to be running locally before the Contextual BM25 (keyword plus semantic hybrid search) code in the Claude Cookbook contextual retrieval guide of September 13, 2024 will work. Docker is the easiest way to start it. The command below creates a single-node local instance and turns Elasticsearch security off.

```bash
docker run -d --name elasticsearch -p 9200:9200 -p 9300:9300 \
-e "discovery.type=single-node" \
-e "xpack.security.enabled=false" \
elasticsearch:9.2.0
```

Confirm it is up with `docker ps | grep elasticsearch`. If port 9200 is in use, run `docker stop elasticsearch && docker rm elasticsearch`, and for other problems read `docker logs elasticsearch`.